A small team builds a market-research agent that should look up competitors online and read their product pages. They run it on a self-hosted Claude Managed Agents server, and they want to know what has to be in place before the agent can look anything up.

Web tools, the tools that let an agent search or fetch, must be turned on first on a self-hosted server. Until that step is done, agents there can't search or fetch.

The team should also check which inference provider their server uses. That provider determines which web tools exist, so the set on their server may not match an example written for Anthropic's hosted Managed Agents service. Some fields of the agent definition, where the model, system prompt and versions are set, depend on the inference provider too.